`FastMCP(...)` and `@mcp.tool` are the two basic building blocks of a server written with FastMCP, the high-level framework in the MCP Python SDK. The constructor receives the server's name. The decorator takes a tool `name` and an `annotations` dictionary and sits above an async function whose input is a Pydantic model. The Python guide in Anthropic's mcp-builder skill shows the pattern this way:

```python
mcp = FastMCP("service_mcp")

@mcp.tool(name="tool_name", annotations={...})
async def tool_function(params: InputModel) -> str:
    # Implementation
    pass
```